An existing post can be turned into a LinkedIn ad from a Claude chat, and the tool for that is the Windsor.ai for Paid Media plugin. Other LinkedIn Ads changes on its claude.com marketplace listing are setting budgets, schedules and targeting, and pausing or enabling campaigns and ads. Every change waits on the user's confirmation, which Claude requests, and an ad created this way begins paused or as a draft.